**Q: I opened `CHANGELOG.md` in the Zoom Meeting SDK Unreal package and it sends me to a Windows changelog. Does that mean I grabbed the Windows package by mistake?**

That link alone doesn't show a wrong download. The partner-built Zoom plugin for Claude (anthropics/knowledge-work-plugins) noted the same thing in its Unreal Meeting SDK versioning reference: the Unreal package's `CHANGELOG.md` pointed to a Windows changelog URL when the reference was written. The reference called this a "packaging inconsistency" and listed it among its contradiction and drift notes. The local Unreal package it observed was named `zoom-meeting-sdk-unreal-engine-6.1.5-full`, version `v6.1.5.43366`, for Unreal Engine `v5.4.3`.